Each time a new AI model is released, Samir's lab group chat fills with leaderboard screenshots. Samir, a computational ecologist, tries a few random questions on the new model and ends up with an impression but no answer about whether it helps him.

According to the Claude Academy course AI Fluency for Scientists (beta), new models come out often and their public scores say little about one's own work. Its section "Set benchmarks for the progress that matters to you" offers a repeatable way to measure whether AI is getting better at the tasks a person cares about, and to decide in advance what to do when it is. Samir would build a five-task benchmark, and with it he could tell in minutes whether a new model is better at his work.